Not every customer of a platform that offers Enterprise Frontier Safeguards (EFS) actually receives EFS, and those customers' Claude API requests have two possible destinations. Someone with no EFS and no zero data retention (ZDR) is served from the workspace without EFS. Someone who has ZDR in place of EFS is served from the workspace for ZDR traffic.